Platform teams running Claude Code on Google Cloud face three questions: how to steer usage without locking people out by accident, how to see current and upcoming spend in detail ahead of the bill, and how to show what value the tokens bought and where it arose. Anthropic labeled these levers control, track and prove. The framework appeared on October 27, 2026, in an article that drew its inspiration from a Google Cloud webinar, titled "Manage costs and demonstrate ROI for Claude Code on Google Cloud".